# Troubleshooting: claude.ai plugins are missing from a Claude Code terminal session

**Symptom.** A plugin that is turned on for your claude.ai account doesn't appear in your terminal. Such a plugin is called a synced plugin and loads under the id `<name>@synced`. Terminal syncing needs Claude Code v2.1.273 or later and a sign-in with your claude.ai account.

If you have already run `/login`, work through these causes.

1. **Another credential is in use.** When `ANTHROPIC_AUTH_TOKEN`, `CLAUDE_CODE_OAUTH_TOKEN`, or an `apiKeyHelper` script provides the credential in place of the claude.ai sign-in, synced plugins neither sync nor load in that session.
2. **The session doesn't fetch feature flags from Anthropic.** Setting `CLAUDE_CODE_DISABLE_NONESSENTIAL_TRAFFIC` is one way to end up in such a session. With only `DISABLE_TELEMETRY` or `DO_NOT_TRACK` set, plugins can still sync on v2.1.341 or later. They stop syncing if you also point `ANTHROPIC_BASE_URL` at a host other than Anthropic's.
3. **The launch mode excludes them.** Sessions in bare mode, sessions started with `--safe-mode`, and sessions whose `--setting-sources` list omits `user` all go without synced plugins.
4. **The sign-in is old.** A sign-in made on an earlier version of Claude Code doesn't cover plugins until Claude Code renews it in the background. Running `/login` again gets you access sooner, and plugin sync then begins the next time you start Claude Code.
5. **Your organization switched the feature off.** Plugins stop syncing when the organization turns off the **Plugins and skills** setting on claude.ai.

Causes 1 to 3 belong to the way a particular session was started, so compare its environment variables and flags with the list. Cause 4 calls for `/login` and a restart. Cause 5 is a setting that your organization controls.